**Q: We have prompts that were written for a different AI model. I heard the Anthropic Console can rework those automatically. Is that correct?**

Yes. The Anthropic Console has a feature for improving prompts that automatically refines them using advanced prompt engineering techniques. Anthropic calls it ideal for two cases. One is yours: adapting prompts that were originally written for other AI models. The other is optimizing prompts that someone wrote by hand. Improvement is a different feature from the Console's prompt generation, where you describe what you want to achieve and Claude creates the prompt.